**From a paragraph of quarterly numbers to a ranked table**

Every quarter Sam, a finance assistant, receives a plain-text performance summary and retypes its figures by hand into a table ranked from highest to lowest.

The prompt-chaining example in the Claude Cookbook notebook "Basic workflows" (Anthropic, December 19, 2024) does this with a Q3 report. Its Python `chain` function feeds each prompt's output into the next prompt:

```python
formatted_result = chain(report, data_processing_steps)
```

`report` holds the text, and `data_processing_steps` is a list of four prompts:

1. Extract only the numerical values and their metrics as 'value: metric' lines.
2. Convert values to percentages where possible.
3. Sort the lines in descending order by numerical value.
4. Format them as a markdown table with Metric and Value columns.

Each prompt includes a short example of the desired format, such as `92%: customer satisfaction`. Sam can borrow that structure, though the code is a sample and not production code.